Before approving a few hours of training time, a department head asks what his postdocs will actually be able to do afterward. He wants specific skills he can point to.

The Claude Academy course AI Fluency for Scientists (beta) names three outcomes. First, learners can get help analyzing sensitive data without sharing the data itself. Second, they can ask for answers that are checkable, with the code, the assumptions and the sources shown, so a result can be inspected before anyone relies on it. Third, they can hand off a whole workflow to an AI and then test whether the result deserves trust.

The course runs about 3 hours across 40 lessons and is aimed at bench, computational and clinical scientists in the life sciences.